A cache probe's printout covers four usage meters from Claude API responses. The probe is a scratch script that tests prompt caching with two byte-identical requests, and it prints every meter for the first request and again for the second:

```
input_tokens
cache_creation_input_tokens
cache_read_input_tokens
output_tokens
```

In order, these count regular input, input written to the cache, input read from the cache, and generated output. Only the second request's `cache_read_input_tokens` decides the exit status, but all four are shown.